Can `claude-mythos-preview` stream a summary of its reasoning for users to read before the reply? It can, and so can the other Mythos models `claude-mythos-5-2`, `claude-mythos-5-1` and `claude-mythos-5`. The Fable line has the same capability through `claude-fable-5-2`, `claude-fable-5-1` and `claude-fable-5`. On the Claude API, all of these appear among the supported models for streaming thinking summaries.